Passing in async mode is required of tests contributed to Anthropic's computer use quickstart, and `pyproject.toml` holds that configuration. A contributor runs them with this command:

```bash
pytest
```

When writing tests for new functionality, `tests/tools/` offers examples of the patterns to follow, and pytest fixtures are used where they are appropriate. The new tests go in the `tests/` directory of the Computer Use Demo in the `anthropics/claude-quickstarts` repository.